**I'm writing the retry loop for Compliance API Delete project. What's the decision logic when the call doesn't return 200?**

For a Claude Enterprise project in the new projects experience, check three conditions in this order and act on the first one that matches:

1. The response has the header `x-should-retry: false`. Stop, and don't repeat the call.
2. The call timed out or returned a 5xx. Repeat it with backoff, meaning increasing waits between attempts.
3. The response is a 429. Wait at least the number of seconds in `retry-after`, then repeat. Back off if another 429 follows.

Order matters, because one response can match more than one rule. A loop is worth having, since a project with many sessions can take several calls to delete.